**Finding out why an MCP server didn't connect in Claude Code**

To learn which HTTP status or error code an MCP (Model Context Protocol) server failed with, and what error text it sent back, run `claude mcp get <name>` and read the `Issue:` line, or look at the end of the server's status line in `claude mcp list`. Inside a session, the `Issue:` row of the `/mcp` detail view shows the server's own text. Claude Code redacts anything credential-like and leaves out the expanded URL because it may hold secrets. This detail accompanies the status `✘ Failed to connect`.